**Briefing for readers of a performance report**

Stakeholders may receive reports built with performance-report, a skill in the Marketing plugin that Anthropic publishes in its knowledge-work-plugins GitHub repository. Such reports are meant for the close of a campaign, for weekly, monthly or quarterly channel summaries, and for cases where data has to become an executive summary with next-period priorities. They combine key metrics, trend analysis, wins and misses, and optimization recommendations ranked by priority. The first seven sections run as follows.

First comes the Executive Summary. It gives an overview of the period in 2-3 sentences, a headline metric with its direction against the prior period (up, down or flat), one key win and one area of concern.

Second is the Key Metrics Dashboard, a summary table of core metrics.

Third, Trend Analysis follows performance week-over-week or month-over-month. It identifies notable inflection points and what caused them, notes seasonal or cyclical patterns, and compares results with benchmarks or targets.

The fourth and fifth sections form a pair. What Worked names the top 3-5 wins, backs them with specific data, offers a hypothesis for why they performed well and says how to replicate or scale them. What Needs Improvement does the reverse for the bottom 3-5 performers, with specific data, hypotheses for the weak results and recommended fixes. In both sections the explanations are framed as hypotheses.

Sixth, Insights and Observations covers patterns that are not obvious from the metrics alone, audience behavior, content or creative themes that resonated, and external factors that may have influenced performance, namely seasonality, news and competitive moves.

Seventh is Recommendations.